**Q: I'm trying out Claude for Financial Advisors. If the rebalance review asks to save my client's holdings and I say "yes, as long as you delete it afterwards," that's still a yes, right?**

No. Anthropic's portfolio-rebalance-review skill sorts conditional answers by whether Claude can meet the condition. A yes with a condition it can meet, such as using a proxy security or excluding a position, is agreement to the save in the analytics platform with that condition applied. Deleting the saved portfolio afterwards is a condition it can't meet, because the plugin has no tool that deletes one. The skill tells Claude to say so in a line and continue as it would without agreement: nothing is saved, and the analytics don't run.